**Locating a tiny icon in a large screenshot with Claude**

Downscaling costs small elements their precision, so a little icon in a big screenshot may come back from Claude with an imprecise position once the image has been shrunk to fit the model's limits. Two remedies apply. One is switching to a model on the high-resolution tier, which has larger image limits. The other is cropping: send just the area around the target, then add the crop's starting x and y to the coordinates Claude returns.